**Q: If a tool shows up in the oncall memory's tools list, Claude treats that as access it has. Correct?**

No. The claude-tag-oncall plugin has Claude record which connectors exist in the workspace in the tools list of the oncall memory, and treat that list as a record of what exists, not as access it has. The oncall memory is kept in the shared workspace notes that Claude Tag rereads at the start of every conversation; each team's `oncall-init` run adds its own part. Actual access comes from agent connectors, the admin-configured credentials Claude holds. When none reaches the data needed, the plugin has Claude ask people in the thread for a paste, an export or a link.